A hotel chain's booking chatbot has run on the same Claude model for a long time, and the maintainer has been asked to move it to a newer one. He opens what he expects to be a single upgrade checklist and wonders where the steps for his chosen model are.

On Claude Platform, migration guides are written per model. The Migration Guide page lists them, so the lookup takes two steps. First, fetch the list:

```bash
curl https://platform.claude.com/docs/en/about-claude/models/migration-guide.md
```

The `.md` ending makes the URL return Markdown. Second, find the guide for the target model, meaning the model the chatbot is moving to, and fetch that guide next. The same sequence applies if he hands the upgrade to a coding agent: have it read the list first, then retrieve the guide for the destination model.